When an organization blocks a plugin, Claude Code does not accept options for that plugin. Anthropic made this change in version 2.1.337 of its agentic coding tool. The refusal applies in three places: the `/plugin install` slash command, `claude plugin install --config`, and `claude plugin configure`. A user who supplies options for a blocked plugin through any of them is refused.